To check a company, client or counterparty against registers from within Claude, the Lawtern plugin for Polish and EU law offers a dedicated skill. It can look at beneficial owners in CRBR, at VIES, REGON and CEIDG, at the Biała Lista VAT (VAT White List) and bank account, and at a KRS extract with its representation history, among other registers. This skill is podmioty. Lawtern's marketplace listing warns that the results are not legal advice.